`claude plugin validate` gained two listings for mod authors in Claude Code 2.1.333 (November 30, 2026). It began to list the names a mod spells at its `$.command.register`, `$.tool.register` and `$.agent.register` calls. It also began to list mods whose `ui.key` hook, which can take a key pressed in the terminal, may take Enter in the prompt box.

```
claude plugin validate
```